An application with several tools has to deliver each set of model-generated inputs to the correct tool and then return what the tool produced to the model. TypeScript developers using the Claude Messages API can leave that routing to the Anthropic TypeScript SDK. They describe each tool's input with a JSON Schema or a Zod schema and pass the tools to a beta method, `client.beta.messages.toolRunner()`:

```typescript
// stockTool and shippingTool are tools defined with the SDK's tool helpers
const finalMessage = await client.beta.messages.toolRunner({
  model: "claude-opus-5-6",
  max_tokens: 1000,
  messages: [{ role: "user", content: "Is item 42 in stock?" }],
  tools: [stockTool, shippingTool]
});
```